**`CLAUDE_CODE_ACCESSIBILITY`**

`CLAUDE_CODE_ACCESSIBILITY=1` is a Claude Code setting that keeps the terminal cursor visible for screen magnifiers. It is easy to mix up with screen reader mode, but it is unrelated and does not turn that mode on. Screen reader users on Claude Code version 2.1.181 or later should use one of these instead:

- `claude --ax-screen-reader` for one session
- `CLAUDE_AX_SCREEN_READER=1` for every session in a terminal
- `"axScreenReader": true` in `~/.claude/settings.json` for permanent use